Google Compute Engine, the MCP server plugin on the Claude marketplace, provides three disk tools and three tools that list other resources. The disk tools are named `get_disk_basic_info`, `get_disk_performance_config` and `list_disks`. The resource-listing tools are `list_accelerator_types`, `list_machine_types` and `list_images`, named for accelerator types, machine types and images.